**I use Claude Code in VS Code, and Persian text in command output suddenly looks scrambled. Is that a known effect, and what else changed in that update?**

It is a stated side effect of Claude Code 2.1.329. In VS Code, command output now shows hidden characters and control sequences, other than plain colors, as symbols. As a result, Persian, Khmer, Lao, Sinhala and Malayalam text can look broken or out of order.

The release made two other VS Code changes. After you decline the trust prompt, a line appears above the message box with Review trust, which brings the prompt back without reloading the window. Also, pressing Down in a permission prompt stops at the last item instead of wrapping around to Yes.